**Q: My app crashed after claiming a prewarmed process. I saw an error result beginning with `not_claimed`, and then the loop threw. What happened? TypeScript Agent SDK.**

Claude Code refused the claim on your `SpareProcess`, the alpha handle from `prewarm()` (SDK v0.3.282 or later). Refusals happen, for example, when the folder doesn't exist or when its project settings set `env`, `agent`, or `model`.

After a refusal, a prompt that `claim()` already sent gets an error result whose text starts with `not_claimed`, and the returned query then throws. Wrap the loop in a try block to continue past the throw:

```typescript
const q = spare.claim({ prompt: "Hello", options: { cwd: "/work/app" } });

try {
  for await (const message of q) {
    console.log(message);
  }
} catch (err) {
  console.error(err);
}
```

The spare's `claimed` promise rejects too. Since your prompt hasn't run, start the session with `query()` instead.